`ResultError` is a Python Agent SDK (`claude-agent-sdk`) exception tied to how a run finishes. The SDK raises it when the Claude Code process exits because the run ended with an error result message, for example a turn-limit error or an API error. It requires Python Agent SDK 0.2.140 or later, so check the installed version before writing a handler that names it.

```python
async def main():
    try:
        async for message in query(prompt="Refactor the parser"):
            print(message)
    except ResultError as e:
        print("Run ended with an error result:", e)
```